**Q: I'm about to hand-write C# code that collects session deltas so I can show a preview of an agent's message. Is there already something for this? Separately, when did tunnels for MCP show up?**

Both questions point to version 12.36.0 (2026-07-16) of the Anthropic C# SDK. That release added a helper, a session delta accumulator for `agent.message` previews, so try it before writing your own accumulation logic.

The same version added support for MCP Tunnels. A later release, 12.52.0 (2026-09-30), described MCP tunnels as a beta when it added a read-only `transport` object to Tunnel and returned the one-time relay `token` in the create response.